# Worked Example: A Freelancer's Month-End With the SuperBooks Connector

A freelance designer keeps her books in SuperBooks, a bookkeeping product, and has connected Claude through the SuperBooks connector, which lets Claude work from her own account. Each of her month-end requests either maps to a connector operation or meets a limit.

**Tidying transactions.** She asks for the month's transactions and notices one in the wrong category. The connector supports listing and inspecting transactions and fixing a category or status. It also supports searching her receipts and matching one to that transaction.

**Chasing and billing.** Next she asks which invoices are unpaid or overdue, then requests a new invoice for a new client. Claude can add the customer and draft the invoice. The SuperBooks listing says the draft is never sent until she says so. Sending it emails the invoice to her customer, and by the listing's account nothing else leaves her account.

**Voiding a duplicate.** One older invoice was issued twice, and she wants the extra voided. Voiding invoices, like deleting, is a destructive operation. It requires the team-level "Destructive AI tools" switch, which is OFF by default, as well as the credential's scope. With the default unchanged, the void is not available.

**Reviewing the numbers.** She asks for profit & loss and her top customers. Both can be pulled, as can burn rate, runway, spending, revenue, balances and recurring expenses.

**Paying a bill.** Her last request is to pay a supplier. The listing states that the connector never moves money, and that bank connections, payments and billing exist only in the SuperBooks app, so she makes the payment outside the chat.